The Model IDs and versioning page explains how three parts of Claude model naming work: model IDs, aliases and pinned snapshots. Claude Haiku 4.5 shows them together on the Claude API, where `claude-haiku-4-5-20251001` is both the model ID and a pinned snapshot, and `claude-haiku-4-5` is a convenience alias resolving to it. The page is part of the Claude Platform documentation and sits at https://platform.claude.com/docs/en/about-claude/models/model-ids-and-versions.